Yuki's log viewer prints whatever the stronger model told her scheduling agent, but some entries are blank even though a consultation clearly took place. Her code joins only the text pieces of each message and ignores everything else.

In Claude Managed Agents (beta header `managed-agents-2026-04-01`), a delivery from the advisor, the more capable model consulted mid-turn, can come back redacted: the content is withheld by the advisor model's policy. Code reading the `content` of an `agent.thread_message_received` event from `anthropic.advisor` should therefore check for blocks of type `"redacted"` before joining the `"text"` blocks. In Python:

```python
def advice_text(content):
    """Render an advisor delivery: joined text, or a marker for the redacted arm."""
    if any(block.type == "redacted" for block in content):
        return "[redacted advice: content withheld by the advisor model's policy]"
    return "".join(block.text for block in content if block.type == "text")
```

Yuki calls `advice_text(ev.content)` when `ev.from_agent_name == "anthropic.advisor"`, and her log shows a marker in place of an empty line.